**Does the tool runner shut my browser down when it finishes?**

*I've been creating a fresh driver for every run because I figured the runner tears down the browser at the end. Is that necessary?*

It isn't necessary, because the runner doesn't tear anything down. In the Anthropic Python and TypeScript SDKs, the tool runner never closes a browser toolset (beta). A single driver instance, the object that operates the browser, can therefore serve several runs.

The other consequence is that closing it is your job once you're done. In Python, open the driver in a `with` statement and do your runs inside that block. In TypeScript, where `browser` is the driver instance, put `await browser.close()` in a `finally` block. If you keep making one driver per run, each of those needs closing as well.